Extended thinking is switched on, yet a Claude Haiku 4.5 tool loop in the Messages API shows no reasoning between its calls. Claude Opus 4.5 would behave the same way. On those two models, interleaved thinking is a beta, and it works only when the deprecated extended thinking is paired with a beta header in the request. The header to add is `interleaved-thinking-2025-05-14`. Models with available status, such as Claude Haiku 5.5, get the feature by default through adaptive thinking.